When a bride approves proofs in a photography studio's client assistant, the app edits the top-level instructions and swaps the tool list so that Claude Sonnet 5.5 can order prints. On that model, each thinking block records the `system` prompt and `tools` that preceded it, so the swap invalidates reasoning already in the chat.

The Claude API feature for this is mid-conversation system messages and tool changes. It covers:

- messages with `role: "system"`, for new instructions partway through
- `clear_at`
- `tool_addition` and `tool_removal`, for changing the available tools
- defining a tool inside a message, which requires the beta `inline-tools-2026-09-15`

The studio's developer leaves the original prompt and tool list as first sent, delivers the ordering instructions in a `role: "system"` message, and introduces the print tool through `tool_addition`.